A language school's lesson builder starts generating 30 audio clips and tells Claude the job has begun. Claude's response is empty and gets dropped. Then the first five clips finish, and the developer considers appending their names to the "begun" block.

That block is the first running result of an async tool call on the Claude API, and output doesn't belong in it. Because the response was left out of `messages`, the block still sits in the last `user` message, which can hold only one result per call. With the new result also `running`, the block stays as it is and the clip names aren't sent yet.

Two paths remain. The builder can keep waiting and include the names in the call's final result. To get them there sooner, it sends the request again and delivers them as a late result after Claude's response.